Before allowing parallel tool calls on a self-hosted Claude Managed Agents (beta) SDK worker, confirm that your tools tolerate being called concurrently. The parallelism is between session threads; one thread's calls still execute in order. Sessions with async tools loosen that rule, serializing only calls to the same built-in tool and treating `write` plus `edit` as one. The default cap is 1, and Python's `None`, TypeScript's `null` or Go's `-1` lifts it. Set it on `EnvironmentWorker` as `max_concurrent_calls` (TypeScript: `maxConcurrentCalls`; Go: `MaxConcurrentCalls`).